**Q: I keep a spare Claude Code process from `prewarm()` sitting idle until a request shows up. How can I tell if it died while waiting, and how do I shut it down myself?**

In the TypeScript Agent SDK (v0.3.282 or later), the alpha `SpareProcess` handle has a member for each job.

The `exited` promise settles when the process exits, whether or not it was claimed. If a spare exits before you claim it, replace it with a new one. Because `exited` also settles for claimed processes, track whether you've called `claim()` before deciding to replace it.

To shut the process down, call `close()`, which terminates it. Before a claim, `close()` discards the spare and rejects the `claimed` promise, so code that awaits `claimed` should handle that rejection.